Hamid leads a two-person data team and has let Claude work on his laptop's files all afternoon. Before he logs off, he wants to see how the extension is set up, change a setting, and look back at what it has been doing.

The extension is Desktop Commander, listed on the Claude marketplace, which gives Claude access to local files and the terminal. Its listing includes four configuration and usage tools. Two concern settings: `get_config` and `set_config_value`. The other two concern activity: `get_usage_stats` and `get_recent_tool_calls`. By their names, the first pair reads the configuration and sets a value in it, while the second pair returns usage statistics and the recent tool calls. Hamid can ask Claude for any of these in natural language.